**Q: Our QA lead wants a checklist of the Linked billing consent screens in order. What should be on it?**

For Linked billing, the Claude API beta that bills your app's usage to a customer's Claude organization, the approval page at `auth.claude.com` goes in this order:

1. **Select an organization**: choose the Claude organization to link. It's skipped if the person belongs to only one Claude Platform organization.
2. **How it works**: read that the organization pays at its own rates, then click **Continue**.
3. **Set a monthly spend limit**: enter a cap, or click **Continue without a limit** and confirm.
4. The last screen: review what your app can do, cap included, then click **Link and authorize**.

Have QA confirm two things on each screen too: your app's name is displayed, and a **Cancel** button is present.